"Why this works (1)" and "Why this works (2)" are required parts of the science teacher plan in Anthropic's `k12-lesson-differentiation` skill, and they cannot be dropped to meet the length budget of about 2,000 words. The skill's science reference tells Claude to tighten phase and tier prose before touching the closers, which are Why this works and Next Steps. It names the most common overrun as a Worksheet tasks line that restates worksheet content instead of naming it.